Carla wants everyone on her mobile team to be able to switch Claude Code into the same reviewing manner of working. She wrote the instructions in a Markdown file, edited them during a terminal session, and was puzzled when nothing changed.

The feature is an output style, a set of instructions that adjusts how Claude works. Each Markdown file in the project's `.claude/output-styles/` directory defines one. Committing the file there shares the style, such as a review mode, with everyone on the project.

Her puzzle has a simple cause. Output styles are read at startup in the terminal, so Claude Code has to be restarted after a style is added or edited. Carla saves her review style in `.claude/output-styles/`, restarts Claude Code to pick up the edit, and commits the file for her teammates.